**My MCP server is hosted, with no package to install, and its endpoint ends in `/mcp/v2.1`. What number am I supposed to publish it under?**

Follow the API version. On the MCP Registry, which is in preview, a remote server that has an API version should align the top-level `version` in `server.json` with that API version. For an endpoint at `v2.1`, a server version of `2.1.0` fits, and the endpoint itself goes in a `remotes` entry:

```json
{
  "version": "2.1.0",
  "remotes": [
    {
      "type": "streamable-http",
      "url": "https://api.myservice.com/mcp/v2.1"
    }
  ]
}
```